A model that refuses mid-turn can leave behind a tool call that never got a result. When another model takes over and the application sends the complete blocks back, that unanswered call sits ahead of the `fallback` block within one `assistant` message. The Claude API skips each call in that position. This skipping is part of how Resumable Messages (beta header `resumption-2026-10-08`) treats a turn after a fallback.